A person gets the last word on clicks, keystrokes and every other non-screenshot action when running the `run` script of the Computer Toolset Quickstart in anthropics/claude-quickstarts. The proposed call is displayed first, and nothing is executed unless the reply is `y`. Screenshots go through without that prompt. The model-free `exercise` script takes the opposite approach and lets all calls through automatically. Both behaviours come from the same mechanism, the toolset's `confirm` option.